Work waiting on the autoscaling orchestrator in a Claude Code self-hosted environment (public beta, Team and Enterprise plans) shows up in three states, each with its own Prometheus series. A session that can't spawn because it is blocked appears in `claude_code_self_hosted_orchestrator_queue_circuit_broken_sessions`. A spawn request that hit a retryable hook failure and is backing off before its retry appears in `claude_code_self_hosted_orchestrator_queue_backing_off_sessions`. A spawn request available to claim at this moment appears in `claude_code_self_hosted_orchestrator_queue_pending_sessions`.